Moving a timed agent job from the hosted service to your own Claude Managed Agents server calls for a look at its inputs. A repository or an uploaded file won't work there, since the self-hosted server takes no resource except memory stores. For initial events, it accepts user messages and nothing else. Within those bounds, aim the client at your server and create the scheduled deployment with the steps you already use on the hosted service.